**Q: Is there a set structure for the descriptions that the seo-ai-visibility skill writes?**

A: Yes, the catalog refresh in this skill from Anthropic's Small Business plugin uses three parts in order. The first sentence says what the product is and who it is for. Specifics follow: dimensions, compatibility, what is in the box and how long it lasts. Anything genuinely distinguishing comes last. The skill's own example description reads:

```
MERV 13 pleated filter for standard 20x25x1 furnace and AC returns. Catches
pollen, dust, pet dander, and smoke particles down to 0.3 microns — the
grade most allergy sufferers want. Six filters, about a year of coverage
at the recommended 60-day change. Fits most residential systems built
after 1995; measure your existing filter before ordering.
```